Outside code depending on shared nodes is the gap that matters most in a version bump. No plan exists yet to record a decision, so it rates Ready-with-gaps, but `brief` must assign every shared node an explicit transition decision before `uplift` migrates it in place. Lacking the ecosystem's migration tool (`upgrade-assistant`, OpenRewrite, `pyupgrade`, `ng`) is also Ready-with-gaps and leaves the delta catalog Claude-derived only. Both runtimes present means a true dual run; only the target's means recorded outputs. With a green build check for the target version, these form the `uplift` verdict in the code-modernization plugin's modernize-preflight command.